To bring Claude together with its own model of how work is organized, Asana integrated Claude into the Work Graph®, a proprietary data model that captures work relationships and context across a company. Anthropic's customer story identifies the route by which this happened: Asana did the integration through collaboration in Anthropic's Early Access Programs.